Samira's team uses Claude through Claude Platform on AWS. She copied a Workspace lookup command that sends an Anthropic API key to `api.anthropic.com`, but what she has in her shell is a set of AWS credentials.

On Claude Platform on AWS, the Get Workspace endpoint lives on a regional AWS host and the request is signed with AWS SigV4, the AWS request-signing scheme. The curl form is:

```bash
curl https://aws-external-anthropic.$AWS_REGION.api.aws/v1/organizations/workspaces/$WORKSPACE_ID \
    -H 'anthropic-version: 2026-10-21' \
    --aws-sigv4 "aws:amz:$AWS_REGION:aws-external-anthropic" \
    --user "$AWS_ACCESS_KEY_ID:$AWS_SECRET_ACCESS_KEY" \
    -H "x-amz-security-token: $AWS_SESSION_TOKEN" \
    -H "anthropic-workspace-id: $ANTHROPIC_AWS_WORKSPACE_ID"
```

The region appears in both the host and the signing string. Two Workspace values also appear: `$WORKSPACE_ID` in the path names the Workspace to retrieve, and `$ANTHROPIC_AWS_WORKSPACE_ID` fills the `anthropic-workspace-id` header.